A DevOps contractor is migrating a client from GitLab to Buildkite. His plan is to edit the existing sign-in rule so that it trusts the new CI system instead of the old one.

That edit is not possible. A federation rule binds an external OIDC identity to Anthropic, and its `issuer_id` is immutable in the Claude API's beta Update Federation Rule endpoint, `POST /v1/organizations/federation_rules/{federation_rule_id}`. The returned rule identifies its issuer in two fields:

```json
{
  "issuer_id": "issuer_id",
  "issuer_name": "issuer_name"
}
```

He can read `issuer_id` and `issuer_name` to confirm which issuer a rule belongs to, but Buildkite needs a new rule. Both GitLab and Buildkite are well-known shared issuers, so rules on either must constrain tenant identity with an identity-bearing claim, a tenant-pinning subject prefix, or a CEL condition referencing an identity claim. The update call requires an OAuth access token with the `org:admin` scope and rejects Admin API keys.